When Anthropic disables an organization webhook endpoint automatically, the Anthropic Terraform provider exposes the reason as a string that can be read but not set. An enabled endpoint shows an empty string there, and so does an endpoint that its user disabled. The attribute carrying this explanation is `disabled_reason` on the `anthropic_beta_organization_webhook` resource.